At an auction house, lot descriptions must be ready before bidding opens. The drafting agent, built on Claude Managed Agents (beta), sometimes consults its advisor, a second model that gives guidance mid-turn, and staff want to skip that step near the deadline without losing the draft.

Each consultation runs in its own thread named `anthropic.advisor`, so the client can interrupt just that thread. In Python, with `advisor_thread_id` holding that thread's ID:

```python
client.beta.sessions.events.send(session.id, events=[{
    "type": "user.interrupt",
    "session_thread_id": advisor_thread_id,
}])
```

The consultation is abandoned, but the agent's turn does not fail. The agent receives a generic notice and keeps working, just as it does when a consultation fails by itself. Keep the `session_thread_id`: a session-level `user.interrupt` halts every thread, the primary included, and terminates the advisor thread with no advice delivered.